**Q: My budget sheet has Claude Mythos at $10 in and $50 out per million tokens. Do those numbers hold for Claude Mythos 5.2?**

Those are the Claude Mythos 5 prices, and Claude Mythos 5.2 is lower. It charges $8 USD per million input tokens, down from $10, and $40 USD per million output tokens, down from $50.

Update the caching row too. Prompt cache reads on Claude Mythos 5.2 cost $0.20 USD per million tokens, while Claude Mythos 5 charges $1 USD. Cache read prices vary by model, so keep a separate figure for each model in your sheet. Claude Mythos 5.2 is available only to organizations verified through Anthropic's verification programs.